Grace administers Windows test machines that get reimaged daily. She launched Claude Code on one of them expecting deletes of the working directory to go through unattended, but the startup line contained this:

```
has no effect while the Windows registry cannot be read for managed settings
```

She was about to close the session and relaunch, which may not be necessary. The notice means that, for now, critical-path removals keep their usual prompt or denial even though `CLAUDE_CODE_EVEN_MORE_DANGEROUSLY_SKIP_PERMISSIONS` is set. Should a later registry read succeed, the variable starts working in the running session without a restart. If prompts or denials persist, another cause may be involved.

From that moment, in `bypassPermissions` mode on Claude Code v2.1.311 or later, a command like `rm -rf ~` can run unasked, so the machine must be an isolated one whose contents she can lose.